Speko is a plugin in the Claude marketplace that gives Claude three voice abilities once a user connects it: making phone calls, transcribing audio and narrating text. Its listing describes Speko itself as a voice AI platform built around voice agents that make and take phone calls, and it sums up the plugin in one line: "Make phone calls, transcribe audio, and narrate text."